The quality floor, a minimum eval score registered before the first round, applies to every cell in Claude's model × effort cost walk, however cheap. Costing less than the incumbent only makes a cell eligible for a probe. In a measured frontier-hard migration, the mid tier at medium effort came in under the incumbent's cost and failed badly. The replayed walk ends at that point and prunes the mid tier's high-effort cell without running it.